Which C# client fits when Claude Models on Google Cloud is the Anthropic managed kind rather than the Google managed kind? The Anthropic C# SDK covers this case in its `Anthropic.GoogleCloud` package, with a client that is in beta. The workspace ID can come from the `ANTHROPIC_GOOGLE_CLOUD_WORKSPACE_ID` environment variable or from `WorkspaceId` on an optional `GoogleCloudClientOptions` value. The client's class name is `AnthropicGoogleCloudClient`.